**Topping up an allowance halfway through**

Long podcast transcripts go to a Claude API agent that produces show notes and chapter markers over many requests. Whenever an episode runs long, the developer's loop raises the agent's token allowance, and cache reads drop right afterward.

The allowance is a task budget: a figure Claude sees and paces itself against, in beta and not available on every current model. Changing it mid-task invalidates the prompt cache, which explains the drop.

The fix is to set the budget once, on the first request of the task, and make no change to it for the rest of that task. To pick a value that rarely needs a top-up, measure per-task token spend without a budget, start at the 99th percentile, and test up or down. The budget is advisory, steering the model without stopping it, so verify adherence on real episodes.